`BetaCostReport` is the object returned by the Claude API's legacy `GET /v1/organizations/cost_report` endpoint. Its `data` array lists the page's time buckets, oldest first, with one bucket per `bucket_width` interval. Intervals without costs are included and carry an empty `results` list. Every bucket has an inclusive `starting_at` and an exclusive `ending_at`, both in RFC 3339 format. A bucket for a day with no costs:

```json
{
  "ending_at": "2025-08-02T00:00:00Z",
  "results": [],
  "starting_at": "2025-08-01T00:00:00Z"
}
```